**Readable advisor output is just a matter of picking a plaintext advisor model, isn't it? My agent's model shouldn't matter.**

It does matter. In Claude Managed Agents (beta), an advisor is the model that the primary thread consults for guidance, and it is either plaintext (your client can read the advice) or redacted (your client gets `[{"type": "redacted"}]`). A plaintext advisor such as `claude-opus-4-8` is valid only when the agent itself runs on `claude-opus-4-8` or below.

Agents on these models can pair only with redacted advisors:

- Claude Opus 5 and later
- Claude Sonnet 5.5 and later
- Claude Fable 5.1 and Claude Fable 5.2
- Claude Mythos 5.1 and Claude Mythos 5.2

For them, client-readable advice is unavailable, and choosing `claude-opus-4-8` anyway is an invalid pairing that returns a 400 when you save the agent.